**Plugin marketplaces**

**Plugin marketplaces** is a field on the **Plugins** page under **Organization settings > Desktop 3P** in the Enterprise Admin Console. In terminal Claude Code, `/plugin` lists these marketplaces with the label `offered by your organization`. Some are skipped, for example marketplaces that need a helper script or that set a level for each plugin. With the field in effect, developers can't use the plugin directory (`/plugin directory`), and plugins installed from that directory don't load.